**I've used plenty of integrations that fetch tickets and little else. How much can Claude look up with the Shortcut plugin, and what are the tools called?**

Twelve retrieval tools appear on the Shortcut plugin's listing in the Claude marketplace, each with a name beginning `get_`. Iterations have three of them: `get_current_iterations`, `get_upcoming_iterations` and `get_iteration`. Stories have two, `get_story` and `get_story_history`. For other planning items there are `get_epic`, `get_objective` and `get_project`, and for people there are `get_member` and `get_team`. The set is completed by `get_doc` and `get_file`. Judging by these names, lookups extend past stories to iterations, epics, objectives, projects, members, teams, docs and files.